**My custom rule for the Claude Code security-guidance plugin has `paths: ["src/tenants/**"]` and never fires. I assumed globs were relative to the repo root?**

They aren't. Globs in `.claude/security-patterns.yaml`, the file that adds rules to the per-edit pattern check, match against the full file path. A project-relative pattern needs a `**/` prefix:

```yaml
patterns:
  - rule_name: tenant_unfiltered_query
    regex: "\\.objects\\.all\\(\\)"
    paths: ["**/src/tenants/**"]
    reminder: "Multi-tenant code must filter by org_id."
```

`paths` is an optional list of globs that limits the rule to matching files. Its counterpart, `exclude_paths`, is an optional list of globs for files to skip. It matches the same way, so give those patterns the `**/` prefix as well.